An integration that Henrik looks after called the same shipping tool on an MCP server for weeks. One morning the calls start failing with a complaint about a missing header, and his script just resends the identical request in a loop.

The Model Context Protocol (MCP) Streamable HTTP transport, version 2026-07-28, describes the recovery. Servers mark tool parameters with `x-mcp-header` in a tool's `inputSchema`, and clients copy those values into `Mcp-Param-*` headers. When a server rejects a request with a `HeaderMismatch` error (code `-32020`) because required `Mcp-Param-*` headers are missing or differ from the body, the tool's schema may have changed.

In that case the client SHOULD call `tools/list` to check the tool's `inputSchema` for changes, and then retry the original request with the appropriate headers. Henrik replaces his loop with those two steps: refresh the tool definition, then rebuild the headers and resend.